# How to move from beta computer use to `computer_toolset_20260801`

The Claude API's computer use tool has two beta versions: `computer_20251124`, which needs the header `computer-use-2025-11-24`, and `computer_20250124`, which needs `computer-use-2025-01-24`. Their stable successor is `computer_toolset_20260801`, and it needs no beta header. Model support differs between tool versions, so check your model first.

**1. Confirm that you are calling the Messages API.** The successor is a client toolset, and client toolsets aren't currently offered as agent tools in Claude Managed Agents. That product has its own built-in agent toolset, MCP toolsets and custom tools.

**2. Declare the toolset.** A client toolset is one `tools` entry that stands for a fixed group of member tools. Anthropic defines their names, descriptions and input schemas, and your application runs each call. Leave out `name`, because the dated `type` already determines the member names:

```json
{ "type": "computer_toolset_20260801" }
```

**3. Clear name conflicts.** The API returns `invalid_request_error` if another tool named `computer` sits beside this entry, or if the entry appears twice. Adding `browser_toolset_20260801`, the first version of the browser use tool, is allowed, provided no other tool is named `browser`.

**4. Update the handler.** Each `tool_use` block puts the member name in `name` and `computer` in `toolset_name`. The `input` contains the member's parameters and has no `action` field. Route on both `toolset_name` and `name`, since `screenshot` also exists in the browser toolset and a custom tool might reuse a member's name.

**5. Review streaming.** Drop the `fine-grained-tool-streaming-2025-05-14` beta header, which is rejected with client toolsets. A member's `input` streams as a single complete `input_json_delta`.